**Q: So if a siege worker hits a usage limit mid-answer, that "END OF ANSWER" line is missing and that's how the run notices? Have I got it?**

You have. In the math-proof plugin's siege skill, each worker is told to close its answer file with the line `=== END OF ANSWER {Q} ===`, where {Q} is the stem of its query file, for example round2_q3. That line is how a finished answer is told from one whose worker was cut off part-way, whether by a usage limit, an error or its turn limit. The check belongs to the plugin's bookkeeping script. The orchestrating session, which launches the workers, never checks for the line itself.